Two workspace setups on Claude Platform let you bring your own encryption key. One keeps data for 30 days and is called Standard data retention. The other is the beta feature Enterprise Frontier Safeguards (EFS). Choose deliberately, because once a key is on the workspace, switching off its data retention is no longer possible. The feature that these rules govern is customer-managed encryption keys, abbreviated CMEK.